**Q: A friend said to add a fact to Claude's memory under "Your Claude," but my settings look different. I see Memory under Capabilities. Where do I put it?**

Seeing Memory in Settings > Capabilities means two things: you have the older Settings layout, and you're on Claude's legacy memory experience, the earlier version that a small number of users still have. To add something, open Settings > Capabilities, click "View and manage memory," and enter the information as an edit. Your friend's path belongs to the updated Settings layout, where legacy memory users go to Settings > Your Claude and select "Open" or "Manage" next to Claude's memory.